**Adding an MCP server in Claude Code's VS Code extension: can I paste the whole command line into the Command field?**

Yes, if it is a plain command line. Claude Code 2.1.336 improved the extension's MCP dialogs, where you set up MCP servers, so that a plain command line pasted into Command is split.

That release made two more improvements to the same dialogs. The sign-in for a claude.ai connector now says how it ends. A server's page also shows the server's scope and address, although this last item applies to the extension's new look, the updated appearance that exists beside the old look.